**`skills` in an agent file**

`skills` in a Claude Managed Agents agent file lists the skills to attach when the Anthropic CLI's `ant apply` (2.18.0 or later) syncs it. Each entry is the path to a skill's directory, the one with `SKILL.md` at its root, written relative to the agent file. IDs such as `agent_01...` or `env_01...` belong in these files only for resources that the repository's files don't manage. Any other value is sent as written.

```markdown
---
# agents/summarizer.md
name: Summarizer
model: claude-sonnet-5-6
skills: [../skills/pr-summary]
---

You are a helpful assistant that writes concise summaries.
```